`CODE_OF_CONDUCT.md`, the Code of Conduct of Anthropic's anthropics/claude-for-legal repository on GitHub, names five expected behaviors for participants. They are to use welcoming and inclusive language, respect differing viewpoints and experiences, accept constructive criticism gracefully, focus on what is best for the community and the project, and show empathy toward other community members.